**We have a long conversation already in the prompt cache. If Claude refuses and we switch models, does the second model read from that cache?**

No, because a prompt cache belongs to one model. When you retry a refused request on a fallback model, the conversation gets written to that model's own cache.

Claude Platform offsets this with fallback credit. With the credit applied, the part of the conversation that was already cached is billed at the cache read price instead. That read price differs by model. Server-side and client-side fallback apply the credit for you, and in a retry you write yourself, you redeem it by sending the token from the refusal.